**What's a concrete example of something the Claude Code team automated with Claude?**

Fiona Fung, Director of Engineering for Claude Code and Claude Cowork, gave one at Code w/ Claude SF 2026: the morning summary of customer feedback channels. Having Claude summarize those channels started as a ritual she did manually with her coffee, and it became something she had running automatically in the background. The example came from a broader habit in how the Claude Code team gathered context. No matter what question someone was trying to answer, she said, the team's process was to also ask "Is there a way to automate it?"